Marta maintains a small library and keeps a second terminal open only to check which files have changed while Claude Code works. Switching windows every few minutes breaks her concentration.

She can run `/diff` inside the session instead. In Claude Code's classic renderer, `/diff` opens the diff dialog, a bordered block above the prompt that lists her changed files with their added and removed line counts. She closes it when she has finished reading. With fullscreen rendering active, the same command opens the diff panel beside the conversation.

By default the dialog compares files against `HEAD`. If Marta has previously chosen a different comparison in the diff panel for this repository, the dialog uses that last choice. The dialog comes from the built-in mod `cc-plugin-diff`; disabling that mod in `/plugin` makes `/diff` open Claude Code's earlier panel and diff viewer.